Kofi turned on file tracking for his migration agent and wrote a loop to store a restore point. The agent edited files as asked, yet his variable for the restore point was still empty when the run finished.

File checkpointing in the Claude Agent SDK uses the UUID of a turn-starting user message as its restore point, and enabling the feature isn't enough to receive those UUIDs. The `replay-user-messages` extra argument is required to get them in the response stream. In Python:

```python
options = ClaudeAgentOptions(
    enable_file_checkpointing=True,
    extra_args={"replay-user-messages": None},
)
```

In TypeScript:

```typescript
const opts = {
  enableFileCheckpointing: true,
  extraArgs: { "replay-user-messages": null }
};
```

With the argument set, each prompt that Kofi's app sends to start a turn is replayed with a UUID, which he can store and later pass to `rewind_files()` or `rewindFiles()`.